Checking Claude Enterprise settings against Anthropic's configuration best practices can be done in one place that shows the status of each control. For controls that Claude can't check, users record attestations, and a PDF report is available for download. This tool is the security center, which Anthropic described as generally available for Claude Enterprise customers in its December 9, 2026 announcement.